Sunita, a platform engineer, bundles several sets of instructions for Claude into one package for her team. After hand-editing the metadata at the top of a few files, she suspects a typo broke one, and she doesn't want to open them all to find it.

Each set is a custom skill, a folder with a `SKILL.md` file that starts with YAML frontmatter, and hers sit inside a plugin folder at paths like `my-plugin/skills/render-chart/SKILL.md`. For skills inside a plugin folder, one terminal command covers them all:

```bash
claude plugin validate ./my-plugin
```

It parses each skill's frontmatter and reports any `SKILL.md` whose frontmatter doesn't parse, which points Sunita to the broken file. After she fixes it and runs the command again, a plugin that passes prints `✔ Validation passed`.